**Q: We use a customer-managed encryption key with Claude Platform. How can we get alerted if our key service starts turning requests away?**

Use organization webhooks, which are in beta. Two event types added on November 16, 2026 cover this case:

- `external_key.failed` is sent when your key management service keeps refusing a customer-managed encryption key.
- `external_key.recovered` is sent when the key works again.

The trigger for the failure event is repeated refusal, where the service keeps rejecting the key. You can open an alert when `external_key.failed` arrives and close it when `external_key.recovered` arrives.